**Q: I'm new to on-call. In the On-Call Kit's test-failure example, what's the very first thing to look at?**

Start by sizing the problem. The first check in `test-failures.md`, the fictional worked-example triage reference in Anthropic's On-Call Kit, is called "Scope it". It uses the metrics source to compare the failure rate by pipeline over the last 6 hours with the same window yesterday. That comparison is meant to answer two questions: is it one pipeline or all of them, and is it one test or many? The file writes the query like this:

```
(query: {{metrics}} → ci.test.failure_rate by pipeline)
```

Here `{{metrics}}` stands for the metrics source. The kit names capabilities rather than vendors, and a generated file, `STACK.md`, maps each capability to the tool that a channel has connected.